**Must a Java application set a key explicitly to call Claude?**

Every call to the Claude API from the Anthropic Java SDK needs a credential, and a request that lacks one comes back as a 401 error. Setting that credential by hand is optional, though. A developer who has signed in with the CLI, or a workload that uses Workload Identity Federation, can leave `apiKey` and `authToken` unset and let the SDK find the credential. The method that performs this lookup is `fromEnv()`, called as `AnthropicOkHttpClient.fromEnv()` or on the client builder.